**Code review: moving a usage report from the Claude API to Claude Platform on AWS**

The script calls the beta endpoint Get Token Usage By Dimension. Its original Claude API form is minimal: `curl -G`, the single query parameter `starting_at`, and a Bearer key that has the `read:analytics` scope or is an Admin API key.

```bash
curl -G https://api.anthropic.com/v1/organizations/analytics/usage \
    -H 'anthropic-version: 2026-10-21' \
    -H 'anthropic-beta: analytics-usage-cost-2026-08-24' \
    -H "Authorization: Bearer $ANTHROPIC_API_KEY" \
    -d 'starting_at=2026-09-01T00:00:00Z'
```

The pull request changed only the hostname. Requested changes:

**Replace the `Authorization` line.** Claude Platform on AWS authenticates this call with AWS SigV4 signing instead of a Bearer key. That means `--aws-sigv4` with the value `aws:amz:$AWS_REGION:aws-external-anthropic`, the access key ID and secret in `--user`, and the session token in `x-amz-security-token`.

**Add the workspace header.** The AWS example request includes `anthropic-workspace-id`, set to `$ANTHROPIC_AWS_WORKSPACE_ID`. It is easy to miss in a port, since the Claude API and Google Cloud examples leave it out.

**Keep everything else.** The path, the two `anthropic-version` and `anthropic-beta` values and `starting_at` carry over as they are.

Suggested version:

```bash
curl -G https://aws-external-anthropic.$AWS_REGION.api.aws/v1/organizations/analytics/usage \
    -H 'anthropic-version: 2026-10-21' \
    -H 'anthropic-beta: analytics-usage-cost-2026-08-24' \
    --aws-sigv4 "aws:amz:$AWS_REGION:aws-external-anthropic" \
    --user "$AWS_ACCESS_KEY_ID:$AWS_SECRET_ACCESS_KEY" \
    -H "x-amz-security-token: $AWS_SESSION_TOKEN" \
    -H "anthropic-workspace-id: $ANTHROPIC_AWS_WORKSPACE_ID" \
    -d 'starting_at=2026-09-01T00:00:00Z'
```

The endpoint is unavailable to organizations with HIPAA readiness enabled, whose requests return a 400 error.